Two authentication libraries are on the shortlist for a hiking-trail review site that wants Claude account login. The developer needs to know which specifications a library must support.

Signing in with Claude (beta; endpoints, parameters and behavior can change) follows OpenID Connect Core 1.0 for the flow and the ID token. Its discovery document, at `https://identity.anthropic.com/users/.well-known/openid-configuration`, follows OpenID Connect Discovery 1.0. Pushed authorization requests (RFC 9126) are optional, so lacking them doesn't rule a library out.

Two known exceptions affect the choice. First, ID tokens are signed with ES256 by default, while OpenID Connect's default is RS256. Configure the library for ES256, or switch the app to RS256 in the Claude Console, and accept only the algorithm that the app is set to, except during a switch. Second, an app can't require a new sign-in, so the site shouldn't plan features around forcing one.